**VoyageAI as the embedding provider**

VoyageAI is the embedding provider recommended in the Claude Academy course "Building with the Claude API". The recommendation exists because Anthropic doesn't currently provide embedding generation. A text embedding is a list of numbers representing the meaning of some text, and a RAG (retrieval-augmented generation) pipeline uses embeddings for semantic search over document chunks. In the course's pipeline, VoyageAI generates them.